# Troubleshooting: a Claude Tag gateway fails to connect

When you connect a gateway on Claude Tag's **Federated agent access** page, the console runs a one-time **connection check**. Its purpose is to confirm that your gateway performs the **subject check**, the per-token test that a token belongs to your organization. If the connection check fails, nothing is registered.

**Is the address acceptable?** It must be public HTTPS, with a domain name, on the standard HTTPS port, like `https://gateway.example.com`. A path, port, trailing slash, IP address, private-network name, Anthropic-owned host or cloud token-exchange host is rejected.

**Can the gateway fetch keys?** It needs to reach `https://identity.anthropic.com` for Anthropic's signing keys.

**Does the root route exist?** The gateway needs a route at the bare address, with no path, that handles an empty `POST`. It verifies the token, returns 2xx for an accepted subject or 401 or 403 for a rejected one, and does nothing more. Agents normally call a path, and one that calls the root gets the same answer.

**Are both test requests answered correctly?**

| Token sent | Required status |
| :- | :- |
| Correct audience, issuer and signature, unexpired, but a subject outside your organization | 401 or 403 |
| The **Control subject**, a reserved test identity in your organization | 2xx |

Any other status on either request fails the check. If the first token is accepted, the subject or `tenant` check is not working, because only that check can reject it. If the second is refused and your gateway lists exact subjects, confirm that the Control subject is in the list. A prefix or `tenant` check accepts it without an entry. Whichever form you use, map the Control subject to no service.